**Q: New to this plugin. Where does the header at the top of a vendor review memo come from?**

It comes from the team's configuration file. Step 6 of the vendor-agreement-review skill, in the commercial-legal plugin of Anthropic's claude-for-legal repository, is where the memo gets assembled, and it tells Claude to prepend the work-product header found in the `## Outputs` section of:

```
~/.claude/plugins/config/claude-for-legal/commercial-legal/CLAUDE.md
```

The header is not the same for everyone. It differs by user role, and the role is recorded under `## Who's using this` in that same file. In the memo template the spot is marked `[WORK-PRODUCT HEADER — per plugin config ## Outputs]`.